**Q: If the road trip planner's agent runs curl with `$NATIONAL_PARK_SERVICE_API_KEY`, then the real key must be sitting in its sandbox, right?**

No, the sandbox holds only a stand-in. In the road trip planner quickstart, that environment variable is an opaque placeholder, so a header like this one contains no secret when the agent sends it:

```
curl -H "X-Api-Key: $NATIONAL_PARK_SERVICE_API_KEY"
```

The real key is stored as a Claude Managed Agents vault credential. At egress, as the request leaves the sandbox, the placeholder is swapped for the real value only when both the host and the location are allowed. The credential's `injection_location` field controls where in the request that swap may happen, such as a header or the JSON body. The agent therefore authenticates with keys it never holds.